# How to add a tool to a hand-written Claude loop (TypeScript)

Suppose a TypeScript agent on the Claude API already has a `get_weather` tool and now needs `get_forecast` too. Two edits are enough.

**Step 1: extend the `tools` array.** Each entry in this array, which is sent with the request, is a JSON schema made of a name, a description and an input schema.

```typescript
{
  name: "get_forecast",
  description: "Get the weather forecast for the next few days for a city.",
  input_schema: {
    type: "object",
    properties: {
      city: { type: "string", description: "The city to check" }
    },
    required: ["city"]
  }
}
```

**Step 2: add a case to the dispatcher.** With several tools, the code picks the function to run by switching on the tool name. Here `getWeather` and `getForecast` are the application's own lookup functions.

```typescript
function runTool(name, input) {
  switch (name) {
    case "get_weather":
      return getWeather(input.city);
    case "get_forecast":
      return getForecast(input.city);
  }
}
```

**The loop needs no change.** It calls `client.messages.create` and inspects `response.stop_reason`. A value of `"tool_use"` means Claude has asked for a tool, so the code runs it and sends the output back. Any other value ends the loop with the final answer. The part that returns results, where `messages` is the conversation so far, looks like this:

```typescript
messages.push({ role: "assistant", content: response.content });

const toolResults = response.content
  .filter((block) => block.type === "tool_use")
  .map((block) => ({
    type: "tool_result",
    tool_use_id: block.id,
    content: runTool(block.name, block.input),
  }));

messages.push({ role: "user", content: toolResults });
```

A third tool takes the same two edits: one more array entry and one more `case`.